**Q: unsplash-chatbot database schema: how many tables, and what's in them?**

Two tables, as shown in the Zoom plugin's Team Chat samples reference. Zoom's unsplash-chatbot is an image search bot for Team Chat, and it keeps a `users` table with a unique `zoom_user_id` and a text `preferences` column, plus a `searches` table that records each `query` with a `timestamp` defaulting to the current time. A foreign key links `searches.user_id` to `users(id)`.

```sql
CREATE TABLE users (
  id INTEGER PRIMARY KEY,
  zoom_user_id TEXT UNIQUE,
  preferences TEXT
);

CREATE TABLE searches (
  id INTEGER PRIMARY KEY,
  user_id INTEGER,
  query TEXT,
  timestamp DATETIME DEFAULT CURRENT_TIMESTAMP,
  FOREIGN KEY (user_id) REFERENCES users(id)
);
```